After the sample server works, your own MCP server can take its place in the quickstart stack for MCP tunnels, a Claude Platform research preview. The server either becomes a service in `docker-compose.yaml` or runs separately on the same Docker network. It also needs an entry under `routes` in `config/mcp-proxy.yaml`, like the sample's `echo: http://hello-mcp:9000`. With both in place, restart the proxy by running `docker compose restart mcp-proxy`.